A developer who changes a helper function and sees no difference in a running Skills Cookbook notebook has hit a known gotcha. Two actions make the change take effect. One is restarting the notebook's kernel, and the other is running these lines to reload the helper module:

```python
import importlib
importlib.reload(file_utils)
```

The module in question is `file_utils.py`, and the claude-cookbooks guide skills/CLAUDE.md lists the problem as "Module Reload Required".